With OpenTelemetry export on the Claude API (`/v1/messages`), each span carries the same zero data retention (ZDR) eligibility as the feature that produced it. The export feature is ZDR eligible under Legacy ZDR and the beta EFS ZDR, but it is not HIPAA eligible, although HIPAA organizations can export metadata. SDK spans travel straight from your environment to your exporter. Once delivered, the data sits outside Anthropic with the service you chose, under that service's retention and access controls.